# Code review: exporting one memory's history from Amazon Bedrock

The script under review should save every past text of a single memory, using the beta List Memory Versions endpoint for Managed Agents memory stores on Amazon Bedrock. `signed_get` is the author's own wrapper around a signed `curl` call.

```bash
BASE="https://bedrock.$AWS_REGION.amazonaws.com/anthropic/v1/memory_stores/$MEMORY_STORE_ID/memory_versions"
signed_get "$BASE?memory_id=$MEMORY_ID&limit=100" | jq -r '.data[].content'
```

**Keep: `memory_id`.** Filtering on the `mem_...` ID suits this job, because the filter tracks the memory across renames and remains usable once the memory is deleted.

**Fix: no text is returned.** List operations default to `view=basic`, as create and update operations do, and only retrieve operations default to `full`. In the basic view `content` is `null`, so the script prints nothing useful until it sends `view=full`.

**Fix: one page is not the whole history.** A `limit` of 100 is the top of the allowed range of 1 to 100 (the default is 20), but the full view caps a page at 20 versions. The script has to read `next_page` and pass it as `page` until the cursor is `null`.

**Handle: remaining nulls.** Even in the full view, `content` is `null` for a version whose `operation` is `deleted` and for a redacted version.

**Note: ordering.** `data` arrives newest first, so the export begins with the latest text.

```bash
URL="$BASE?memory_id=$MEMORY_ID&view=full&limit=20"
CURSOR=""
while :; do
  RESP=$(signed_get "$URL${CURSOR:+&page=$CURSOR}")
  printf '%s' "$RESP" | jq -r '.data[] | select(.content != null) | .content'
  CURSOR=$(printf '%s' "$RESP" | jq -r '.next_page // empty')
  [ -z "$CURSOR" ] && break
done
```